**Q: What happens in the claude-for-manufacturing daily report when the floor plan and the machine data don't line up, say a machine missing from one or the other?**

The worked example in the floor layout contract of Anthropic's claude-for-manufacturing plugin covers both directions. `HAAS-UMC-01` is in the data but on no layout row, so every report lists it under *Not on the floor plan* with its figures. `Bar saw` is the reverse case: it is on the drawing but in no data, so it is drawn as a neutral outline and listed under *On the plan, not in the data*. Its row has `-` for the asset and the status `unmapped`:

```
| Bar saw | - | - | 0.77,0.64,0.16,0.22 | Cell D | clear | unmapped | - |
```